On launch morning, a marketing manager at a recipe-planning company opens the Claude directory to take a screenshot of the new listing. Next to the company's MCP connector she sees the word **Community**, and she messages the engineer to ask whether somebody picked the wrong option on the form.

Nobody made a mistake. An MCP connector published in the Claude directory is listed with the **Community** label by default. Anthropic scans each connector submission automatically and, by default, approves it as a Community connector, which the developer then publishes by selecting **Publish** in the developer portal at claude.ai/directory/manage. Some submissions also get a review from a person. A second label, **Verified**, exists, but there is no application for it. Anthropic's "Connector verification" page explains what each label means to the people installing a connector.